Uber Eats is one of the plugins listed in the Claude marketplace, where its page sits at claude.com/marketplace/plugins/uber-eats. The listing carries the tagline "Explore restaurants and dishes" directly under the plugin's name. An "Add to Claude" link on the same page is the way the plugin is added to Claude, and that link opens in a new tab.